**My hook auto-approves file edits, but it seems to do nothing once Claude Code is in plan mode. Bug?**

That's intended. In Claude Code's plan mode, an `"allow"` from a `PreToolUse` hook (a shell command run before the permission prompt) has no effect on a file edit or on any other call that isn't read-only. The call is prompted, blocked, or approved exactly as it would be if the hook didn't exist. The hook isn't ignored entirely, because Claude Code still applies any `updatedInput` it returns.

`ExitPlanMode` is the exception. When the hook answers that tool with `"allow"` together with `updatedInput`, it runs without a prompt. Approving the plan or switching to a different permission mode lifts the limit on your edits.